**Reviewing something other than your current branch in Claude Code**

Sometimes the code you want checked is a pull request, a different branch, a particular file path, or a range of Git revisions. Claude Code's `/code-review` command handles all four. Put the effort level first, then any flags, and finish with the number, name, path or range:

```text
/code-review medium --comment 1234
```

That trailing text is called the target. If you use `ultra`, be aware that Claude Code interprets the trailing text in a different way.